The validation agent template in the plugin-dev agent triggering guide sets up a Claude Code plugin agent for validating code before commit or merge. Two scenarios appear in its "When to invoke" body section. In "Pre-commit validation" the user signals readiness to commit, and the agent runs validation first and surfaces any issues. In "Explicit validation request" the user asks directly for the code to be validated.

```markdown
## When to invoke

- **Pre-commit validation.** The user signals readiness to commit. Run validation first and surface any issues.
- **Explicit validation request.** The user asks for the code to be validated.
```